Text to SQL is a natural language processing task. It takes a question written in ordinary, human-readable text and converts it into a structured SQL query, which lets people work with a database in natural language. The Claude Cookbook guide "Text to SQL with Claude", published September 23, 2024 and configured with the model `claude-sonnet-5-5`, describes Claude as able to understand context, interpret complex queries and generate accurate SQL statements. Those three abilities are why the guide builds its system on Claude.